An operations lead moved the procurement connector to a new address, and buyers now report that Claude asks again before sending files it used to send. The change ended their approvals. In Claude Desktop on 3P 19.56994.0 or later, Claude asks a user before it sends the first file to, or saves the first file from, a managed MCP server. That approval lasts until one of three things happens: the user disconnects the server, the administrator removes the server's entry from `managedMcpServers`, or the administrator changes the entry's `url`.

A shorter lifetime is also possible. With `mcpPersistentAlwaysAllowEnabled` set to `false` in the managed configuration, an approval lasts only for the session. If users see the question in every new session, that key is the one to check.